**Q: How does the rebalance review in Claude for Financial Advisors vet holdings data before computing drift, and what if that vetting step fails to run?**

The `portfolio-rebalance-review` skill places a data-sanity gate before Step 2, the drift analysis. Claude dispatches a subagent, `Agent(claude-for-financial-advisors:holdings-sanity)`, in the foreground (`run_in_background: false`) so the result arrives within the same turn. It hands over the holdings data, the reported portfolio or household value, and the sleeve structure from the IPS (investment policy statement) or model if one is on file. If the dispatch errors, is refused because the concurrent-subagent limit is reached, or hasn't returned by the time Claude would end its turn, Claude runs the seven checks itself. It must never end its turn or start Step 2 with the gate outstanding.